Editors at a recipe magazine review every file their layout agent wants to write. When the agent aims at the published folder, the editor refuses, then types a separate chat note explaining where drafts belong. The developer wants the refusal and the explanation to arrive together.

Claude Managed Agents supports this through `deny_message`, an optional field on a `user.tool_confirmation` event whose `result` is `"deny"`. The `user.tool_confirmation` event is how a client answers a tool call that paused for approval.

```json
{ "type": "user.tool_confirmation", "tool_use_id": "sevt_def456", "result": "deny", "deny_message": "Write this file to the drafts folder instead" }
```

The platform hands that text to the agent as the result of the rejected tool call, which lets the agent change its approach. The editor's reason box can therefore feed `deny_message` directly. The `tool_use_id` is the `sevt_...` ID of the event that requested the call, and a denial with no message is still valid.